Some model and platform combinations in the Claude API cannot take a `role: "system"` entry inside `messages[]`, yet the application may still need to pass along a new instruction mid-conversation with the same caching profile. The instruction then goes into a user turn, wrapped in a tag, as in this JSON:

```json
{"role": "user", "content": "<system-reminder>Terse mode enabled - keep responses under 40 words.</system-reminder>\n<user text>"}
```

This is the `<system-reminder>` block. Unlike the system role, it is spoofable: any source able to write user-visible input can imitate it.